Finding out who can get into a shared Claude project, switching someone between "Can view" and "Can edit," and removing a member are all handled in one place on Team and Enterprise plans. A role is changed by picking a new one for that member. Removal is done by the project creator, who chooses "Remove access" after clicking the member's current role. The place for these tasks is the project's sharing menu.